To save a configuration step, a developer at a payroll software firm wrote a tamper-checking script that copies the organization's ID from the first API response and then checks signed records against it. The script is trusting the very service it is supposed to check.

For the Access Transparency transparency log (beta, read through the Compliance API), the organization UUID should come from the Organization page of the Claude Console, `platform.claude.com/settings/organization`. The developer then builds the log's origin, its fixed identifying string, locally:

```text
axt.anthropic.com/<organization UUID>
```

The Activity Feed serves the same value as `organization_uuid`, but the Console copy is the one to use. This value is what makes a checkpoint, the signed statement of the log's state, belong to your organization. Neither the UUID nor the origin should be read from the API under verification.